AWS CloudTrail logging for Claude Platform on AWS is something you configure inside your own AWS account. Switching it on doesn't give AWS or Anthropic access to your content beyond what is necessary for billing and service operation. Anthropic's recommendation is to log your activity on a rolling basis of 30 days or more, so you can understand usage patterns and investigate issues.